**`run_in_background: true` across three session types**

`run_in_background: true` is the `Bash` option that lets the eval runner keep working while the session does something else. In `/claude-api hillclimb`, the loop that improves a Claude-powered app against a fixed eval, its use depends on the session. An interactive session starts the runner as one `Bash` call with the option set, and an SDK session that stays open does the same. A one-shot headless `-p` run is the exception: the eval belongs in the foreground there, since background work is stopped once that run ends.